**Removing the managed profile before Claude Desktop uses the admin console**

The Claude Desktop configuration profile or registry policy has to be removed during migration to the Enterprise Admin Console, including one that holds nothing but bootstrap keys. Removal means deleting the keys (in the Windows registry, the values), not blanking them. For example, an empty `bootstrapUrl` left as the only key makes the app ignore the admin console and open standard Claude Desktop. On Windows, both locations need checking:

```
HKLM\SOFTWARE\Policies\Claude
HKCU\SOFTWARE\Policies\Claude
```